**Q: Developers keep cloning repos that bring their own `.mcp.json`. Can I stop those servers from connecting without breaking plugins?**

Yes. In Claude Desktop on 3P (third-party deployments), use `strictPluginOnlyCustomization`, an enum array available since version 19.56994.0:

```json
{"strictPluginOnlyCustomization": ["mcp"]}
```

Claude Code then connects no MCP server from a repository's `.mcp.json` or sub-agent files, or from a user's Claude Code files. Plugins' servers still run, and servers that users add in the Claude Desktop app still connect. The key also accepts `skills`, `agents` and `hooks`, but only `["mcp"]` has an effect. Claude Code managed settings usually win over this key without `parentSettingsBehavior: merge`.